**Q: Can Anthropic actually refuse my CMEK attachment? A colleague says there are prerequisites, but I figured owning the key was enough.**

Yes, it can. Before you attach a customer-managed encryption key (CMEK), do two things:

1. Turn on the Compliance API for your organization.
2. Check that Anthropic has approved your organization for Access Transparency, the feature that records each human view of your covered content by Anthropic personnel.

Without both, Anthropic can refuse to attach the key, so having only one in place leaves you open to a refusal. Enterprise Frontier Safeguards and Enterprise Data Controls already include the approval. If you have neither, ask your Anthropic account representative for it before you try to attach the key.